**Q: Who are the parties involved in making Claude's enterprise-managed auth work?**

Anthropic describes Claude's enterprise-managed authorization as working across three groups. The first is the identity providers, which govern access; Okta was the one supported at the June 18, 2026 launch. The second is the MCP providers, which support the standard, meaning the Enterprise-Managed Authorization extension to the Model Context Protocol. The third is the Claude customers, the organizations deploying managed connections across their teams.